# How to check a new project tags integration, from access to reports

Project tags are a beta feature of the Claude Admin API. They set values for your organization's tag keys on projects, and reports show usage under those values. These steps help locate a problem in a new integration.

**1. Send the beta header.** Every project tags request needs it, with the value `ce-project-tags-2026-10-09`.

**2. List your tag keys.** Use the Admin API key and headers that the integration itself uses. This call is the test to run whenever all requests come back `404`. A `404` here shows that the endpoints are unavailable to the request: the beta header was left off, the key is for a parent organization, or your organization has no access to project tags. For the parent organization case, use a key from the organization that holds the projects.

**3. Read any `403` for a code.** Look at `error.details.error_code`:

- With `ip_not_in_allowed_range`, the call came from an address that your organization's IP allowlist doesn't cover. Run it from an allowed address.
- With no code, the Admin API key is missing the scope that this request needs.

**4. Set a tag, then look at a report.** A report can show the previous value, or none, after a recent change, so look again later. When the change isn't recent, ask three questions:

- Did the usage happen before the tag was set?
- Does the usage have no project?
- Was the project upgraded?